**Design note: a recent-channels panel for Claude Tag**

An internal admin page needs to show the most recently created set-up Slack channels of a workspace, along with the settings that each channel stores. The data comes from the Claude API's beta Claude Tag organization API.

**Endpoint.** The panel calls `GET /v1/organizations/claude_tag/slack_channels` (List Slack Channels). It covers one Slack workspace per request, so a page that shows several workspaces makes a request for each. Results already arrive newest first by `created_at`, which means that the panel does no sorting of its own.

**Page size.** The panel shows ten rows and sends `limit=10`. Any value between 1 and 100 is allowed, and leaving the parameter out would return the default of 20 items per page.

**Settings view.** Because the panel reports what each channel itself stores, it omits the optional boolean `include_inherited`. Omitting it and sending `false` have the same effect on `settings`.

**Workspaces that return 404.** When the organization owns a workspace only through a Slack Enterprise Grid, the endpoint answers 404 until that workspace is set up. The panel's message for a 404 mentions this possibility.

**Refused requests.** For a 403, the panel displays the value of `error.details.error_code` from the response body. The documented values for this endpoint are `organization_level_scoped_api_key_required`, `api_key_scope_missing`, `compliance_configuration_restricted` and `claude_tag_writes_not_enabled`. A fallback handler covers the general HTTP errors, which any method of the API can also return.